**After a reviewer rejects some text entry**

A reviewer sees the text that Claude wants to enter on the desktop and declines. The agent's run goes on. With the beta computer toolset in Claude's Python and TypeScript SDKs, the declined call is answered with an error result, which tells Claude what happened. For the `type` tool, the wording is `The user did not grant permission to run 'type'. Do not retry it unless the user asks you to.` The decision reaches the SDK through `confirm`, the approval callable that you pass to your desktop driver.